**Q: Our subagent is already invoked through a tool call, so the `as-tool` verdict in single-agent-loop-kit can't apply to it, can it? I read that verdict as "convert this to a tool."**

It can apply. In the audit of Anthropic's single-agent-loop-kit, `as-tool` holds even if the subagent is already reached through a tool call today. The verdict means the subagent stays, with a structured result and no voice of its own.

It is the right verdict for a subagent that should keep its own context and can do its job from one brief, in one bounded call. The main agent calls it like any other tool, receives the structured result, and keeps the conversation with the user.